A data-migration agent produces several log lines between requests, and the developer wonders whether to send each line as its own block.

Async tools on the Claude Messages API allow one result per call in a message. After the call's first `tool_result` with `status: "running"`, later output travels as late results. When several late outputs are pending for one call, join them into one block, put a line break between the texts, and use the `status` of the newest:

```json
{
  "type": "tool_result",
  "tool_use_id": "toolu_01",
  "content": "Job 12: orders table copied.\nJob 12: invoices table copied. All done.",
  "status": "completed"
}
```

Here the earlier output was a progress update and the newest finished the job, so the block says `completed`. One join is off limits: a late output must not be joined to the call's first running result.